A developer who has both a Messages API integration and a Managed Agents deployment can cover only the first with the Claude SDK's refusal-retry middleware. For the agents, a refused turn needs its own handling. For the Messages side, requests should go through the beta Messages methods of the SDK, because those are the calls that the middleware processes while it remains in beta. The feature with this scope is client-side fallback.